**Q: Can I keep a draft or helper file in the email-agent demo's listeners folder without it getting loaded?**

Yes. Start its name with an underscore. In the email-agent demo of Anthropic's claude-agent-sdk-demos repository, listeners are TypeScript scripts that react to email events, and `ListenersManager.loadAllListeners()` is the method that loads them. It clears the currently loaded listeners, reads `agent/custom_scripts/listeners`, and loads only files that pass this test:

```typescript
if (file.endsWith(".ts") && !file.startsWith("_")) {
  await this.loadListener(file);
}
```

A file named `_draft.ts` is passed over, as is anything that does not end in `.ts`. When the method finishes, it returns an array of the `ListenerConfig` objects that were loaded. Each call begins by emptying the set, so the result reflects the directory as it was just read.